**A colleague told me the Semrush plugin for Claude draws on about 28.6 billion backlinks. Is that the right number?**

No, your colleague has mixed up two figures. The 28.6 billion figure is the keyword count. The Semrush listing in the Claude marketplace claims access to 28.6 billion keywords, 808 million domain profiles, 142 geo databases and 43 trillion backlinks, so the backlink count is in the trillions. The listing writes these numbers as "28.6B keywords, 808M domain profiles, 142 geo databases, and 43T backlinks" and describes them as "the data behind every SEO, competitor, and market decision worth making." All four numbers are the listing's own claims about the data that the Semrush plugin can reach.